The Supplemental Anthropic Interviewer Privacy Policy lists two investigative purposes that share the same legal footing: investigating and resolving disputes, and investigating and resolving security issues. For each, Anthropic may process Study Participation Data, the responses, metadata and account data collected from participants in its studies, surveys, or interviews. The legal bases in both cases are legal obligation and legitimate interests.